Dana tutors law students in an academic support office. A student brings her a Property outline with two bracketed notes, one about what the professor may have stressed and one about an exception nobody has pinned down, and asks what to do with them.

The notes come from the outline-builder skill of the law-student plugin in Anthropic's claude-for-legal repository. `[CHECK CLASS NOTES — professor may have emphasized something here]` appears where professor-specific emphasis matters and the skill can't know it, so the student should look back at class notes. `[EXCEPTION UNCLEAR — casebook mentions an exception, find the rule]` marks a known exception whose detail is unresolved, so the student has to find the rule. Dana can explain that the skill scaffolds an outline and leaves the student to fill rules from notes and the casebook.